Up to 70% less alert fatigue and triage and response times that are up to 60% faster are the results Anthropic reports for one cybersecurity customer. The drop in alert fatigue is credited to automating the triage of security alerts with Claude, accessed through Amazon Bedrock. The customer behind these figures is Panther, a security monitoring platform for the cloud and the subject of an Anthropic case study.